**Where does my prompt text go in a PHP call to Claude?**

*I've got a `$client` object from Anthropic's PHP SDK and a question I'd like answered. I was hunting for some kind of prompt argument that takes a plain string. Am I looking for the wrong thing?*

Your text goes inside the `messages:` argument of `$client->messages->create()`. That argument is an array of associative arrays, each with a `role` and a `content` key. Two more named arguments go with it: `model:` picks the model and `maxTokens:` sets the token limit.

```php
$message = $client->messages->create(
    model: 'claude-opus-5-6',
    maxTokens: 16000,
    messages: [
        ['role' => 'user', 'content' => 'What is the capital of France?'],
    ],
);
```

Notice the two levels of brackets: even a single user turn is wrapped in the outer array. This example targets Claude Opus 5.6, and the reply arrives as blocks in `$message->content`.